**Q: I'd like to add a little sample script to the Anthropic PHP SDK repo. Am I right that the examples folder is safe from the code generator?**

Yes. In the anthropics/anthropic-sdk-php repository, the generator that produces most of the SDK's code will never modify the contents of the `examples/` directory. The contributing guide says that all files in `examples/` can be freely edited or added to, so you can either change an existing example or drop in a new file.

That makes `examples/` different from the generated parts of the Anthropic SDK for PHP, where manual patches persist but may run into merge conflicts with the generator's changes.